For recommendations on investment in paid and organic channels, the Attribution PPC & Organic - Automations.app plugin for Claude includes a skill that turns observed performance into a plan with bounds on it. Two kinds of figures stay apart in that plan: averages that were observed, and projections of incremental results. The plugin's marketplace listing names this skill attribution-budget-decisions.